`response.is_success` is the check that starts error handling after a Python `httpx` call to `https://auth.claude.com/v1/oauth/revoke`, the endpoint that unlinks a user in the beta for signing in with Claude. When it is false, the code extracts just the `error` value, tolerates a body that isn't JSON, and discards anything that isn't a string, so the response body stays out of logs.

```python
if not response.is_success:
    try:
        error = response.json().get("error")
    except ValueError:
        error = None
    code = error if isinstance(error, str) else ""
    raise RuntimeError(f"Revoke failed: {response.status_code} {code}")
```